Reading a million tokens from the prompt cache for $0.20 USD, against $4 USD for a million input tokens, is one model's list pricing in Anthropic's cache duration measurement. Storing a million tokens cost $5 USD for a 5-minute entry and $8 USD for a 1-hour entry, and a million output tokens cost $20 USD. Cache-read prices differ by model, so these figures do not transfer to other Claude models. They belong to Claude Opus 5.5.